A code-review tool's admin presses save on a workspace and gets exactly one failed check, starting "Another organization's External Storage". Before acting, she needs to note which storage setting carries the error.

Her Amazon S3 bucket is customer-owned storage for Enterprise Frontier Safeguards (beta), selected in the Claude Console. When that message is the sole failure, the response differs by setting:

| Error appears under | Action |
| --- | --- |
| **Safety Case and Transcript storage** | Contact your Anthropic account team. |
| **Sealed Safety Data storage** | Choose a new bucket name with a key and roles of its own, and restart with **Connect storage**. |

Hers is under **Sealed Safety Data storage**, so she creates a new bucket. Any other failed check is handled by fixing its cause and saving the workspace again, and she can ask her account team if the cause is unclear.